**One change for both budget and speed**

Finance has asked a help-desk administrator to cut spending on an internal assistant, while employees complain that it answers slowly. The assistant runs on Claude through Amazon Bedrock and sends the same long IT handbook with every question. The administrator assumes that she must choose one problem to fix.

Prompt caching addresses both. Requests that use cached content are cheaper and faster to execute, because Claude reuses the work it already did on that content and does not repeat it. The first request writes Claude's work on the handbook to the cache, and later requests carrying the same handbook can read from it.

Two conditions limit the gain. The feature is only useful for content that is sent repeatedly, and the cache lives for 5 minutes, so closely spaced questions benefit most.